**Q: I've worked with PDF annotation tooling before and am used to specifying rectangles by hand. Why does the PDF Viewer plugin steer Claude away from that for text?**

The reason is that `highlight_text` finds the coordinates automatically. The `/pdf-viewer:annotate` command, in the PDF Viewer plugin from Anthropic's anthropics/knowledge-work-plugins repository, advises Claude in its tips to "Prefer `highlight_text` over manual `rects` for text". Here `rects` are rectangles specified manually, and `highlight_text` is the annotation type that locates the text on its own. The advice is stated as a preference and applies to marking up text. The command's list of text markup types agrees with it, naming `highlight_text` as preferred alongside highlight, underline and strikethrough.